**Q: In a Claude Code cloud session I set `GH_HOST` to our non-github.com host, and `gh api` refuses to run. How do I reach that host?**

Name the host on the call itself, either with `--hostname` or with a full URL. Claude Code 2.1.290, released October 5, 2026, changed the built-in `gh api` in cloud sessions to refuse a host other than github.com when it is set through `GH_HOST` or `GH_REPO`. Switching from one variable to the other therefore won't get around the refusal. The release also made stderr note requests that go to other hosts, so expect that note when you use `--hostname` or a full URL for a host besides github.com.